`"tools": null` and `"tools": []` both clear the tool list inside an `agent_with_overrides` object, the per-session overrides form in Claude Managed Agents (beta). One condition blocks this. If the session's effective `skills`, meaning the skills it ends up with after overrides, is non-empty, the create request returns a 400 error, because skills require the `read` tool. When the session has no skills, either spelling succeeds and the session runs with `tools` cleared.